# Case study: a platform team's console for Managed Agents and spend, in C#

A platform team runs Managed Agents for several product groups and keeps an internal console written with the Anthropic C# SDK. The console grew as releases shipped in late 2026.

In September, version 12.47.0 (2026-09-10) let the session form treat `authorization_token` as unnecessary for public GitHub repositories. That release also brought auto mode tool permissions for Managed Agents.

Two releases landed on 2026-09-30. With 12.52.0, session idle events carried a refusal stop reason and `stop_details`, and session errors had repository error types, so the session view began showing both. With 12.53.0, the list spend limits endpoint arrived, and the team added a spend tab.

October extended the agent side first. Version 12.55.0 (2026-10-09) added workflows, multiagent configuration and thread status filtering. Version 12.56.0 (2026-10-14) added `execution_identity` to agents.

The spend tab then changed twice. Version 12.57.0 (2026-10-14) returned a Console organization's usage-tier spend cap as a spend limit. Because that limit is read-only, the team showed it as a fixed row. Version 13.0.0 (2026-10-21) gave list spend limits a `workspace_id` filter and the `usage_tier` scope type, and the team used the filter to narrow the tab to one workspace.

That last step was scheduled separately, because 13.0.0 was a major release whose support for API version 2026-10-21 was marked as a breaking change.